# Post-incident review: the log-analysis agent's first week on Claude Sonnet 5.6

Our log-analysis agent moved from Claude Sonnet 5.5 to Claude Sonnet 5.6. We recorded four findings, and the API returned no error for any of them.

**Finding 1: dropped streams.** We request thinking summaries with `display: "summarized"`. Claude Sonnet 5.5 streams each summary while it reasons. Claude Sonnet 5.6 returns each summary after the reasoning ends, although the rest of the response still streams. Our client treated the wait as a dead connection. *Action:* show progress during the wait and adjust the client to avoid timeouts.

**Finding 2: lost query results.** We use context editing, a beta feature that can clear old tool results from a conversation. Claude Sonnet 5.5 gets a warning before the clearing, and our agent saved its notes at that point. Claude Sonnet 5.6 gets no warning. *Action:* verify that the agent saves the results it needs in time.

**Finding 3: missing reasoning after a handoff.** Some sessions pass one step to Claude Sonnet 5.5. Thinking blocks (the parts of a response that hold the model's reasoning) from Claude Sonnet 5.6 carry over only to Claude Opus 5.6, so the API dropped them from those requests. *Action:* keep sending the full history, so that Claude Sonnet 5.6 can read its blocks when the session returns to it.

**Finding 4: an unexpected remark.** One report mentioned the model's writing speed. The API adds a short note with that approximate speed to Claude Sonnet 5.6's system prompt, and the model might mention the speed or repeat the note. No request parameter disables it. Its text isn't billed, but it counts toward the context window and any task budget. *Action:* allow for it in capacity estimates.